**New to this: can an app that embeds Claude Code, like Claude Desktop, hand it policy of its own? Can admins rein that in?**

Yes to both. An embedding host, meaning an application such as Claude Desktop that runs Claude Code inside itself, can pass policy to Claude Code through the SDK's `managedSettings` option. It is a separate managed source with its own rule for when it applies, alongside Claude apps gateway policies, MDM-delivered policies, and a local `managed-settings.json`.

To limit what a host supplies this way, administrators use the `allowManaged*Only` locks, which restrict the policy arriving through `managedSettings`.